Four out of five is the share of top winners at one global hackathon who weren't professional developers. The number is reported in the description of a Code with Claude session by Jun Tsuji, whose subject is the democratization of software development. The competition that produced the result was the Built with Opus hackathon, and the count covers its top five winners.